Teams that want Claude to work with the customer information they keep in HubSpot can use an integration built for that purpose. Its tagline, "CRM context for every answer, insight, and action," refers to customer relationship management (CRM) data, and its description opens with bringing HubSpot customer context into Claude. This integration is listed simply as HubSpot in the Claude marketplace, at claude.com/marketplace/plugins/hubspot.